**Q: My reading is that tables in the Small Business plugin's pages skip the spreadsheet-style grid and push numbers to the right. Have I got that?**

You have. The artifact style guide of Anthropic's Small Business plugin calls for hairline row dividers and no heavy grid. Numbers are right-aligned in `--font-mono`, the monospace font token, and the guide's example marks numeric cells with `class="num"`. To handle width, the table is wrapped in `.table-scroll`:

```html
<div class="table-scroll">
  <table>
    <thead><tr><th>Customer</th><th>Amount</th><th>Days overdue</th></tr></thead>
    <tbody>
      <tr><td>Corwin & Bay</td><td class="num">USD 1,240</td><td class="num">14</td></tr>
    </tbody>
  </table>
</div>
```

Here the amount and the days overdue carry the `num` class, while the customer name stays an ordinary cell.